**Q: I don't have time to rebuild my Claude pipeline. Any small prompt edits that cut down on made-up answers?**

Two techniques from Claude Academy's Introduction to Evals course each need only a line or two added to the prompt you already have.

The first lets the model say "I don't know." State in the prompt what to return when the document doesn't hold the answer, such as `null`.

The second is quoting before answering. Have the model pull out the sentence that supports its answer first, and then answer from that sentence, so every answer matches something in the document.

The course's August 2026 demo combined them on Claude Haiku 4.5, and none of its five unsupported answers came back on the rerun. Results will differ on newer models.